**Approving nearly every call while rules still hold**

For an agent whose tool calls should be approved with as few stops as possible, the Claude Agent SDK has a mode that approves everything reaching the permission mode step, apart from actions that no mode auto-approves. Deny rules keep blocking calls, and ask rules keep routing calls to the `canUseTool` callback, because both are checked earlier. In TypeScript the mode is selected like this:

```typescript
permissionMode: 'bypassPermissions'
```